A file identifier obtained earlier from the Claude Compliance API can later be not found if the file belongs to a project whose `is_coordinated` is true and has been saved since. In such projects, each save gives the file a new identifier together with a new `created_at` timestamp, and these identifiers begin with `claude_proj_file_`. The value in question is the opaque `id` of a `ProjectFile`, the binary file object returned by List project attachments (`GET /v1/compliance/apps/projects/{project_id}/attachments`).